**Searching for a function that doesn't exist**

Sofia builds internal tools at a logistics firm. Her dispatch playbooks sit in a database, and she has spent an hour hunting through the Claude Agent SDK for a call that hands a playbook to the agent as a named, load-when-needed workflow.

What she wants is a skill, a markdown file of specialized knowledge or a workflow that the agent loads on demand. The SDK has no programmatic API for registering skills. They must be created as filesystem artifacts, in this layout:

```
.claude/skills/<name>/SKILL.md
```

Sofia therefore writes each playbook to disk before starting the agent, for example as `.claude/skills/late-shipment/SKILL.md`, and includes `"project"` in `settingSources` (`setting_sources` in Python) so the SDK discovers it. The `skills` option on `query()` only selects which skills the main agent can invoke. It does not define new ones.